**Can I pin a Claude Managed Agents session to a particular branch or commit of my GitHub repo? I figured it always clones `main`.**

You can pin it, and the default isn't `main` as such: with no `checkout` field, the `github_repository` resource uses the repository's default branch, whatever that is named. The optional `checkout` field accepts two shapes. Use `{type: "branch", name: "..."}` for a branch, or `{type: "commit", sha: "..."}` for an exact commit. This TypeScript entry for the `resources` array of `client.beta.sessions.create()` selects a branch:

```ts
{
  type: 'github_repository',
  url: 'https://github.com/owner/repo',
  authorization_token: process.env.GITHUB_TOKEN,
  checkout: { type: 'branch', name: 'develop' },
}
```

For a commit, write `checkout: { type: 'commit', sha: commitSha }`, where `commitSha` holds the commit's SHA.